While testing, QA engineer Hana Novak tried extreme numbers on the company's Claude Desktop login server: polling every two minutes, tokens lasting a full year, and an approval page left open over lunch. The app did not go along with any of them.

That behavior is built in. In Claude Desktop's device-code bootstrap mode, where the server returning per-user configuration also runs the RFC 8628 device-code grant, the app applies its own bounds:

- The polling interval is limited to between 1 and 30 seconds.
- The grant times out after 5 minutes.
- The token lifetime that the server returns is limited to between 5 minutes and 30 days.

Hana's test plan should use an `interval` and a token `expires_in` inside those ranges, such as `5` and `3600`, and have the tester approve the user code within 5 minutes.